Which requests fail with 404 tells a Zoom Team Chat developer where to look. If every channel API gives a 404, an old UI is out of step with new backend routes. If it is the bot token call, the token URL (`/oauth/token`) is the first suspect, followed by the proxy path. Both rules come from the "Fast Decision Tree" in the partner-built Zoom plugin's Team Chat runbook.